A developer joining a solar installation company receives her own Claude API key, one that covers the whole organization. She is writing a Python quote explainer and has to make clear which workspace its requests belong to.

When a personal or service account key is scoped to the organization, requests must name the workspace themselves. The workspace ID goes in the `anthropic-workspace-id` request header. The Anthropic Python SDK has a per-request option for selecting the workspace, described under "Select a workspace" on the Developer API keys page, so the choice can be made for each call.

The header requirement is tied to that kind of key: personal or service account, with organization scope. API keys are also not the only way to authenticate. Workload Identity Federation is another of the authentication options for the Claude API.